A weather-data company traces only a fraction of its traffic. Its forecast MCP server, which Claude calls as a tool, records every call regardless, so the tracing backend fills with fragments that belong to skipped traces. An engineer considers inventing a custom "don't trace" argument.

No extra argument is needed. The W3C `traceparent` header carries a sampled flag. When a request to the Claude API has that flag off, the API emits no OpenTelemetry span for the request, but it still sends the `traceparent` to the MCP server and keeps the flag as it was.

The value arrives in `params._meta` of requests such as `tools/call`, for servers connected with the Messages API's MCP connector or the Managed Agents MCP connector. The forecast server reads the flag there and can tell whether to record its own spans.